# Pull request description: mark customers approved under written criteria

**Summary.** This Python change marks end customers who qualify for zero data retention (ZDR) under criteria that Anthropic approved in writing. Such customers get the `policy` value on their Claude user profile instead of an eligibility list version.

```python
def mark_by_written_criteria(client, profile_id):
    profile = client.beta.user_profiles.update(
        profile_id,
        policy_attestations={"efs_edc_20261119": {"type": "policy"}},
        betas=["platform-efs-attestation-2026-11-05"],
    )
    return profile.policy_attestations
```

**When it can't be used.** An organization that has to name a list version receives a `400` for this value.

**What calling it commits us to.** The mark tells Anthropic that we established this customer's eligibility as our terms require, and that we hold whatever records those terms call for, which Anthropic might audit. It is valid for the checked customer alone, so callers must pass that customer's own profile and never share it with another.

**Access failures to surface in logs.**

| Status | Cause | Action |
| --- | --- | --- |
| `400` | Our organization lacks access to the list | Stop and report |
| `403` | Credential isn't developer role or higher | Fix the credential |
| `403` | Organization can't mark end customers | Check that the terms were accepted and that the credential is from the organization serving these customers |
| `503` | Anthropic couldn't check access | Retry |

**Follow-up, not in this change.** The request path must send the marked profile's ID on each of that customer's requests. It must also choose the workspace from our eligibility results, since one service handles eligible and ineligible customers. On the Claude API that takes a credential per workspace, such as a service account's federated token; on Claude Platform on AWS and Claude Models on Google Cloud (Anthropic managed), each request names its workspace. Workspace-scoped resources in the old workspace become unreachable after a switch.